**Decision guide: does Adspirer Marketing Analytics & Attribution fit the job?**

Four questions settle whether this Claude marketplace plugin matches a team's task.

**Is the goal to understand results or to change campaigns?** For understanding, the plugin fits, because it reads and analyzes advertising and analytics data. For changes, it does not. Creating, modifying, pausing and spending are all outside its abilities by design. Its listing sends campaign execution to three other products: Adspirer Search Ads, Social Ads or Retail Media Ads.

**Are reports being pieced together from several dashboards?** The plugin acts as a read-only marketing analytics agent that unifies reporting and attribution across advertising channels. A user asks a question in conversation and receives the answer there.

**Is it unclear which channels deserve credit?** Multi-touch attribution considers the several ad contacts that precede a conversion rather than only one. The plugin supplies multi-touch attribution context across paid channels, and it places competitor ad research beside the user's own creatives. The listing says that this lets users see where budget is being over- and under-credited.

**Does the work cover more than one account or brand?** Agencies and in-house teams are the stated audience. The plugin supports multi-account and multi-marketplace reporting, produces client reporting across an agency's whole book of clients, and lets a user switch between brands and accounts within the conversation.

A team that needs both analysis and execution would use this plugin for the first and one of the three execution products for the second.